Choosing a deployment, and not setting a parameter, is how fast mode gets selected for Claude Fable 5.2 on one platform. A developer porting Messages API code that contains `speed: "fast"` to Claude in Microsoft Foundry deletes that setting and changes where the requests are sent. For deployments hosted on Anthropic, the destination is a `claude-fable-5-2-fast` deployment.